In `/claude-api hillclimb`, the workflow for iteratively improving a Claude-powered app against a fixed eval, failures are studied by opening the actual transcripts from the eval run. Pattern-matching on summary statistics is not an accepted substitute. The loop of run, read, change and re-run is simple, and whether it works comes down to discipline. Reading real transcripts is one part of that discipline, along with tracking which change caused which effect and keeping a clean record of attempts.